After a naming cleanup, a platform engineer notices that a plugin's tools no longer follow the approval rules he wrote, and that the organization's permission rules for the same server are missing too.

Both symptoms come from renaming an entry in `managedMcpServers`, the key that pushes MCP servers to users of Claude Desktop on 3P (third-party). An entry's `toolPolicy`, which sets tool approval by tool name, also covers a plugin's server that has the entry's URL or name. If the plugin's server matched by name, the policy may stop applying to it once the name changes. A permission policy's rules for the server do not carry over to the new name either.

The fix has two parts. He checks whether the plugin's server still matches the entry, and he enters the permission policy's rules for that server again in the Admin Console.